**The Claude Code limits that switching models gets around**

Changing to a different model family with `/model` keeps a developer working in Claude Code when the limit they reached is specific to one family. A developer blocked on Opus, for instance, can select a model that isn't Opus and continue. Session and weekly limits on subscription plans are the exception, since all models share those windows. The messages that signal the family-specific case are "You've hit your Opus limit" and "You've hit your Sonnet limit".